Wen, a platform engineer, is writing a nightly job that stamps owner labels onto the company's Claude projects. She has several keys in her secrets manager and needs to decide which one the job should load.

The job calls Update Project Tags, the Claude Admin API endpoint at `POST /v1/organizations/apps/projects/{claude_project_id}/tags`, which is in beta for eligible Claude Enterprise organizations. The credential it accepts is an organization-level Admin API key that carries the `write:project_tags` scope. A scope is a permission attached to the key, and `write:project_tags` is the one this write needs. Wen should check two things about the key she picks: that it is an Admin API key at the organization level, and that `write:project_tags` is among its scopes. She then passes it in the request:

```bash
-H "Authorization: Bearer $ANTHROPIC_API_KEY"
```